A greeting card company wants Claude to tag its artwork library, and the backend developer has reserved a day to write a second response parser, assuming that picture questions return some special format.

They don't. In the Claude Messages API, the reply to an image question is structured like any text-only reply: a `message` whose role is `assistant`, with a `text` block in `content`. Anthropic's vision example, in which `claude-opus-5-6` describes a flat-design sunset illustration, returns this (excerpted):

```json
{
  "type": "message",
  "role": "assistant",
  "content": [{"type": "text", "text": "This image is a beautiful minimalist/flat-design illustration of a sunset landscape. ..."}],
  "model": "claude-opus-5-6",
  "stop_reason": "end_turn",
  "usage": {"input_tokens": 1030, "output_tokens": 350}
}
```

The existing parser can be reused, locating the `text` block by its `type`. The `usage` figures, 1030 tokens in and 350 out, cover one image plus a short question in that particular request.